Pulling call logs and emails automatically from a case management system like Clio is a possibility that Anthropic's legal-clinic plugin mentions but does not provide in v1. The documentation frames such an integration as something that could be built and labels it a future addition. In v1, client contacts held in outside systems are not recorded on their own. This limit is stated for `/client-comms-log`, the skill in the claude-for-legal GitHub repository that keeps a law school clinic's per-case communications log.